**`workspace_uuid` came back `null` in a Transcript for a Safety Case. Is the file damaged, and what else identifies the sender?**

The file is fine. In Enterprise Frontier Safeguards (beta), `workspace_uuid` is `null` when the message names no workspace. When it's set, it holds the workspace's UUID, not the `wrkspc_` ID.

Two other fields help with attribution. `organization_uuid` names the organization that sent the message, and `request` includes the `metadata` parameter that you sent, so `request.metadata.user_id` carries your user ID. Messages from Claude Managed Agents sessions are the exception: that field holds the session's `sesn_...` ID.

The Transcript also records `id` (the message ID), `request_time` (when Anthropic recorded the message), `source` (where it came from), and `schema_version` (the format's version).